**Q: I've got helper modules in my plugin's `lib/` folder. Is there an example of an agent file pointing at shared code like that?**

There is one in `enterprise-devops`, the advanced sample plugin in the plugin-structure skill of Anthropic's plugin-dev plugin. Its deployment-orchestrator agent reaches the plugin's shared `lib/` code through `${CLAUDE_PLUGIN_ROOT}`, the variable that Claude Code plugins use for portable path references. For monitoring, the agent file shows this snippet:

```javascript
const { DatadogClient } = require('${CLAUDE_PLUGIN_ROOT}/lib/integrations/datadog')
const metrics = await DatadogClient.getMetrics(service, timeRange)
```

The first line loads `DatadogClient` from the sample's `lib/integrations/datadog.js`. The second awaits `getMetrics`, called with a `service` and a `timeRange`, and stores the result in `metrics`.